The Streamable HTTP transport of the Model Context Protocol (MCP), specification version 2026-07-28, handles cancellation through the connection itself. A client cancels a request by closing that request's SSE response stream, and the server MUST treat the client's disconnect as cancellation of the request. The `notifications/cancelled` message, which carries client cancellations on the stdio transport, is neither required nor expected here.